The Chatbase MCP server, Chatbase's official Claude connector, opens two kinds of information to Claude beyond tickets and knowledge. The first is leads: Claude can read the leads and customer data that Chatbase agents collect, so they can be followed up in a CRM (customer relationship management system). The second is analytics, reported per agent, covering conversations, sentiment, escalations and ratings.